How engineering teams are rethinking their work with AI, including how they build with Claude Code, how they design their organizations and how their workflows are shifting, is the subject of a conversation series published on claude.com. The guests are technical leaders, such as the CTOs of Uber and Shopify and the CEO of Stripe. The interviewer is the person who created Claude Code at Anthropic, and the series carries his name: Office Hours with Boris Cherny.